**My understanding is that Kai's CTO singled out consistency as Claude's main strength. Right?**

That's correct. Damiano Bolzoni, co-founder and CTO of the cybersecurity company Kai, said, "What stood out about Claude was its consistency." He added that Claude's combination of analysis, depth and instruction-following held up across the volume and variety of inputs Kai's customers bring to the platform every day. His assessment came out of Kai's side-by-side model tests on representative tasks from Continuous Threat Exposure Management (CTEM), the process of identifying, prioritizing, validating and remediating exposures. Those tests measured extraction accuracy, schema compliance, hallucination rate, latency, cost and how much human cleanup each result needed. Kai routes its work across Claude Sonnet and Opus models.